To turn any answer a student picks into a next step, the teacher guide gives every choice its own table row under three headings:

```html
<tr><th scope="col" style="width:22%">Response</th><th scope="col" style="width:40%">What it suggests</th><th scope="col">Suggested next step</th></tr>
```

A correct response is included too: its row states what the student can now do according to the confirmed focus and names what would extend or advance that. The table follows a line beginning "✓ Correct answer:" under each item. This interpretation table comes from the `k12-check-for-understanding` skill in Anthropic's `anthropics/k12-teacher-skills` GitHub repository.